# Confirmation versus result: two replies in Claude Managed Agents

A TypeScript client of Claude Managed Agents can answer an `agent.custom_tool_use` event, which is the session's request to run one of the developer's own tools, with two kinds of event. They do different jobs.

| | `user.tool_confirmation` | `user.custom_tool_result` |
|---|---|---|
| Purpose | Records a decision | Delivers the tool's output |
| ID field | `tool_use_id` | `custom_tool_use_id` |
| Payload field | `result`: `"allow"` or `"deny"` | `content`: an array of blocks |
| Sent with | `client.beta.sessions.events.send` | `client.beta.sessions.events.send` |

**What they share.** One beta method carries both. Its first argument is `session.id`, and its second is an object of the form `{ events: [...] }`. In both events the ID value is the `id` of the tool call event.

**What a result looks like.** It consists of `type`, `custom_tool_use_id` and `content`:

```typescript
{
  type: "user.custom_tool_result",
  custom_tool_use_id: "sevt_abc123",
  content: [{ type: "text", text: "All 42 tests passed." }],
}
```

**When both are needed.** A call whose `evaluated_permission` field is `"ask"` waits for a decision. If the user approves, the client sends the confirmation with `result: "allow"` first, then runs the tool, then sends the result. An approval contains no output, and the tool's code lives in the client, so stopping after the confirmation leaves the call without its result.

**When only the confirmation is sent.** If the user turns down an `"ask"` call, this event is the client's entire answer:

```typescript
{ type: "user.tool_confirmation", tool_use_id: event.id, result: "deny" }
```

The tool stays unexecuted, and no `user.custom_tool_result` follows.